**MCP servers in Claude Code**

MCP servers are one of Claude Code's customization options, and their role is to provide external tools and integrations. This puts them in an entirely different category from skills, which supply task-specific expertise as instructions that load on demand. A Claude Code setup can include both at once, with each feature handling its own specialty.